Chasing slow responses in a code-review bot built on the Claude API, an engineer suspects that part of the job lies outside pure speed work. He asks whether he must abandon `/claude-api latency-optimize` or whether it can pass him along.

It can. `latency-optimize`, the claude-api skill's workflow for cutting time per completed task, has a sibling for spend, `cost-optimize`, and four further handover targets:

- `build-eval`
- `prompt-audit`
- `hillclimb`
- `preserved-thinking-migration`

The part of the workflow's guide titled "Start from what the user asked" says when each handover applies, so the choice follows from his request.

Saying yes to another guide only starts it. That guide's sign-offs and billed runs keep their own yes, so accepting a handover does not authorize spending there.